# Questions about bucket regions and names for customer-owned storage on Google Cloud

These answers cover customer-owned storage, a feature of Enterprise Frontier Safeguards (in beta) that keeps Sealed Safety Data in your own Google Cloud Storage bucket. "External Storage" is the Admin API's name for Anthropic's record of the bucket, and the Claude Console calls that record a storage destination.

**Where do I find the regions I can pick?**
Open the **Connect storage** dialog in the Claude Console. Every entry in its **Google Cloud region** list is allowed.

**Why does `us-east5` keep coming up?**
It is the region Anthropic recommends, since Anthropic's reads and writes to your bucket come from `us-east5`. Putting the bucket elsewhere can affect what you pay for network transfer.

**Will Claude run in the region I choose?**
The choice has no effect on that. A bucket's region decides only where your cloud provider stores its objects. Model inference, and Anthropic's processing of your data, happen in the same places whichever region the bucket uses.

**How do I learn that Anthropic won't accept my values?**
When Anthropic refuses the region, the project number or the bucket name, the activate request comes back as a 400 error that has no `error.details.error_code`. Read the error's `message`, which tells you what to do.

**What if the bucket name is already taken?**
Delete the storage destination, then repeat the bucket creation and test with a different name in a new, empty folder. The key and roles from the first `terraform apply` remain in your project.

**And if the check reports that another organization has used this bucket?**
That report can come from **Test setup** in the Console or from the activate request. The remedy is the same restart, with a new bucket name and a new empty folder. The first apply's bucket, key and roles stay where they are.